**We've been sending the beta header to get past 200K tokens with Claude Opus 4.6. I figure we have to strip it out of our code now or requests will break?**

You don't need to touch the code. With general availability of the 1M-token context window for Claude Opus 4.6 and Claude Sonnet 4.6, Anthropic says no beta header is required, and requests over 200K tokens work automatically. If your application is already sending the beta header, it is ignored, so no code changes are required. Both cases work: a new integration can send a long request without the header, and an existing integration can keep sending the header as before.